**Q:** To see usage for one of our Claude API keys, do I paste the secret key itself into the usage report URL? That feels wrong.

**A:** Your instinct is right: the filter takes the key's ID. On `/v1/organizations/usage_report/messages`, `api_key_ids[]` accepts IDs that look like `apikey_01Rj2N8SVvo6BePZj99NhmiT`, which the List API Keys endpoint returns. Workspaces follow the same pattern with `workspace_ids[]`, and their IDs come from the List Workspaces endpoint or the Claude Console. Repeat either parameter to pass several IDs:

```text
api_key_ids[]=apikey_01Rj2N8SVvo6BePZj99NhmiT&api_key_ids[]=apikey_01ABC123DEF456GHI789JKL&workspace_ids[]=wrkspc_01JwQvzr7rXLA5AGx3HKfFUJ
```

The request itself authenticates with an Admin API credential. This endpoint is part of the legacy Usage and Cost API for Claude Console organizations; the Usage and Cost Analytics API (beta) is the choice for new integrations.